**Schema first, and no conversion between skills**

No transformation step may sit between the skill that diagnoses a breakdown and the skill that writes the daily report, and the record's schema has to exist before either skill is built. Under that rule, whatever `breakdown-diagnosis` emits must already be in the exact shape that `daily-production-report` takes in. Both conditions come from the build note for Chain 4 of the claude-for-manufacturing plugin, the chain that runs from a breakdown to the next report.